# Comparing three inspection skills in PaidSync's Google Tag Manager plugin

Three of the skills in Google Tag Manager Skills by PaidSync.ai, a plugin in the Claude marketplace, audit or check an existing Google Tag Manager container, the collection of tags, triggers and variables. They differ in how much of the container they take as their subject. The table draws on PaidSync's listing.

| Skill | Subject | Examples of what it covers |
|---|---|---|
| `gtm-container-audit` | Every tag | Vendor and type, what each tag fires on, paused tags, tags with no trigger, duplicate base tags |
| `gtm-conversion-tags-check` | Every conversion tag | Google Ads conversion and Conversion Linker, GA4 events, and Meta, LinkedIn, TikTok and Microsoft UET event tags, plus the trigger each fires on |
| `gtm-consent-mode-check` | Consent Mode v2 | Consent defaults set on Consent Initialization before any tag, and all four consent types |

The audit has the widest scope, since it takes in every tag, and it can be run from the container's export or from the live container. The conversion check narrows the view to conversion tags, spanning Google's own tags and those of Meta, LinkedIn, TikTok and Microsoft. These two skills share an interest in firing, because each one looks at what sets a tag off.

Consent is a different axis. The consent check asks about order, meaning whether defaults are in place on Consent Initialization ahead of all tags, and about the four consent types, three of which are `ad_storage`, `analytics_storage` and `ad_user_data`.